**Do I need to set digests in Helm when the MCP tunnel images come from a private registry?**

*I assumed that moving the Claude Enterprise MCP tunnel stack to our registry means filling in the repository and digest for every image in `values.yaml`. Right?*

For straight copies of the release, no. Under `gateway.image` and `tunnel.client.image`, set only `repository`. Leaving the rest alone lets the digests in the Helm chart apply, which is why the images should be copied with a tool that keeps digests, such as `crane copy`. Also list your pull Secret under `imagePullSecrets`.

There is one exception. If you built your own images for a forward proxy, by adding that proxy's CA (certificate authority) to them, set `digest` as well as `repository` for those images.